`x-amz-security-token` is the header that carries the AWS session token in the curl request for List Workspace Rate Limits on Claude Platform on AWS. It accompanies the access key ID and secret access key used for AWS SigV4 signing, so the request includes all three AWS credential values:

```bash
--user "$AWS_ACCESS_KEY_ID:$AWS_SECRET_ACCESS_KEY" \
-H "x-amz-security-token: $AWS_SESSION_TOKEN"
```

The endpoint lists the rate limits of the workspace named in the URL path.